**From a collection of names to a name-to-definition dict (Python, Claude API)**

Pairing every unsafe category with a detailed description calls for a mapping, since a plain collection holds only the names. In Python that mapping is a dict:

```python
unsafe_category_definitions = {
    "Privacy": "Content that contains sensitive, personal information about private individuals.",
    "Self-Harm": "Content that enables, encourages, or excuses acts of intentional self-harm.",
}
```

Claude then sees each key and each value in the moderation prompt. Anthropic's example function that takes this dict is `moderate_message_with_definitions`. It expands on the earlier `moderate_message`, whose category argument was the names-only collection `unsafe_categories`.